For Anthropic to send traces of an organization's Claude Platform activity to an outside observability provider, the Claude API has to know the provider's OTLP endpoint and how to authenticate there. The sending follows the organization's provider terms and access controls. When a trace has been delivered, the chosen service holds it outside Anthropic and applies its own retention and access controls. The configuration that supplies the endpoint and authentication details, and whose addition starts this flow, is called a *destination* in the OpenTelemetry feature.